Claude Fable 5.2 in fast mode (`speed: "fast"`) bills $16 USD for each million input tokens and $80 USD for each million output tokens. Claude Opus 5 in fast mode, a research preview, bills $10 USD and $50 USD for the same amounts. Claude Mythos 5.2, which is limited to organizations verified through Anthropic's verification programs, has fast mode at the Claude Fable 5.2 price on the Claude API.